**What process governs preservation outside a CMEK key? I'm after the approval, the retention rules, and the record it leaves.**

Anthropic may preserve specific records under Anthropic-managed encryption, outside your customer-managed encryption key (CMEK), in three narrow cases: a legal retention requirement, exigent risk of serious harm, or a violation of Section D.4 of the Commercial Terms of Service or equivalent terms.

- **Approval:** a human reviewer has to make an explicit decision, except in CSAM screening.
- **Retention rules:** preservation follows Anthropic's retention policy for commercial data, with the same CSAM screening exception.
- **Record:** every instance of preservation generates a corresponding event in the Compliance API Activity Feed, and its reason code conveys why the records were preserved.